Runway generates and edits video, images and audio. It appears on Claude Marketplace, Anthropic's catalog of partner agents and products, as one of the marketing and creative tools announced on November 4, 2026. Anthropic describes it as helping creative and marketing teams turn a brief into finished assets and edit footage with natural language.